On a campsite-booking site, logged-in campers submit a form to attach their Claude account. The developer's redirect helper answers with status 307, and the site's Content Security Policy has a `form-action` directive that lists only the site itself.

Both settings need a change when adding Sign in with Claude (beta) to a logged-in account. That process starts from a `POST` form, which holds the account's ID and is covered by CSRF protection. A 307 redirect sends the form's contents on, so the handler must redirect with status 302 or 303.

The policy needs one addition: `https://auth.claude.com` goes into the `form-action` directive.

```text
form-action 'self' https://auth.claude.com
```

This addition applies only to a site whose Content Security Policy has a `form-action` directive.